**Troubleshooting: a Claude API key changed behavior after someone was removed**

*Symptom:* A member was removed from a Claude Platform workspace (a subdivision of the organization) or from the organization itself. Some API keys then failed, while others kept working.

*Cause:* The outcome depends on the type of key. Identify the type, then match it below.

**Personal key.** This key belongs to a user. Shortly after that user is removed from a workspace, the key stops working in that workspace. Removal from the whole organization goes further and archives the key.

**Service account key.** Its fate follows the service account, and it stops working in a workspace shortly after the service account is removed from it. Removing the person who created the key does not stop it.

**Workspace key.** These legacy keys have no owner, and they continue to work after a user is removed. A workspace key that still succeeds after a removal is behaving as designed.

**Key in the Claude Code workspace.** Anthropic creates this workspace automatically when a member of the organization first signs in to Claude Code with a Claude Console account, and it keeps Claude Code's keys, usage, and rate limits isolated from other workloads. Each key there is bound to the member who created it and stops working once that member is removed.

*Related symptom:* A user who left the organization was re-invited, and their old personal keys still fail. Archived keys are not restored by a new invitation. The returning user has to create new keys.